**Protocol Errors and blind retries in SEP-1303**

A Protocol Error in the Model Context Protocol (MCP) is a standard JSON-RPC error, such as `-32602` "Invalid params". SEP-1303 (created 2025-08-05, status Final) identifies a pitfall in using one for an input validation failure: the MCP client catches it at the application level, so the model never learns why the call was rejected and retries blindly. In the SEP's flight-booking example, a `book_flight` call with a past date is rejected this way, the model sends another past date, and the cycle repeats until failure. For authoritative requirements, the current MCP specification takes precedence over this historical record.